**What an automatic check doesn't cover**

During a day-long genomics session, a bioinformatician sends dozens of requests in one Claude Science chat, working on files from his lab's server. He assumes that every step, and every value taken from a paper, has been verified automatically.

Auto-review in Claude Science checks Claude's answer, figures, and files against the code and output behind them, within stated limits. It can miss things. It doesn't check outside sources, so it hasn't checked those values against the papers. It can't always open files on the user's own compute, such as his connected server, and it may cover only part of a very long analysis.

Frequency is capped too. Auto-review runs at most once per message sent and up to 20 times per chat in 24 hours. He should check any result himself before he relies on it.